OpenID Connect (OIDC) discovery is the standard mechanism Anthropic uses to validate Google Cloud identity tokens in Workload Identity Federation (WIF) for the Claude API. These tokens carry the issuer `https://accounts.google.com`, and Google publishes its discovery document publicly. Anthropic can therefore check a token directly, without extra configuration in Google Cloud. The matching federation issuer on the Anthropic side is registered in discovery mode:

```json
{
  "name": "gcp",
  "issuer_url": "https://accounts.google.com",
  "jwks": { "type": "discovery" }
}
```